A QA specialist has written new test cases for two classes in the Anthropic SDK for PHP and must decide where to save them. One class is already tested; the other has no tests at all.

REVIEW.md in anthropics/anthropic-sdk-php answers both cases. A new test file for a class that already has one is reported as Important, so his cases for the first class go into its existing test file. For the second class, location follows the code: a class under `src/Lib/<Area>/` with no test file gets one under `tests/Lib/<Area>/`, where `<Area>` is the same folder name on both sides. He checks for an existing file first and creates a new one only for the class that lacks it.